**Losing stored data by unpublishing an older Claude artifact**

Unpublishing can erase everything an older Claude artifact has saved, and the deletion is permanent. This happens with legacy artifacts, meaning those made in a chat before September 16, 2026. Their storage is also narrower than that of new artifacts: each one holds 20 MB at most and takes only text, with no images, files, or binary data. Artifact storage in general runs on the web and Claude Desktop under Pro, Max, Ultra, Team, and Enterprise plans.